# Self-hosted environments in Claude Code and the role of wrapper scripts

A self-hosted environment runs Claude Code cloud sessions on infrastructure that your organization operates. The work is done by a runner, a process that you deploy yourself. The feature is in public beta on Team and Enterprise plans, and it stays off until an Owner turns on **Allow self-hosted environments** on the **Cloud environments** admin page at claude.ai/admin-settings/cloud-environments.

Left unconfigured, the runner does three things for a session: it clones the session's repository, it spawns Claude Code, and it cleans up. A platform engineer who needs different behavior has extension points to work with, namely wrapper scripts for per-session credentials, lifecycle hooks, and on-demand runner spawning. Their reach extends from provisioning credentials for one session to replacing checkout entirely.

Wrappers and hooks are executable files. They run on the runner host, and that host is a Linux or macOS machine.

A wrapper script is the right extension point when every session needs preparation that the runner cannot perform by itself. Four kinds of preparation call for one:

- Issuing short-lived credentials that are scoped to the person who created the session
- Exporting secrets that belong to a specific environment
- Getting language toolchains ready
- Placing resource limits around the child process, meaning the Claude Code process that serves the session

A team whose sessions need only a cloned repository and Claude Code can run with the defaults. A team whose sessions must first receive a creator-scoped credential or a prepared toolchain adds a wrapper.